The agent ID of a public Slack channel in Claude Tag may not stay exclusive to that channel once it is shared inside an Enterprise Grid. Other sessions can then use the same agent ID, for example sessions in other public channels that were shared the same way. For Federated agent access, this means a rule pinned to that agent's subject (`sub`) accepts identity tokens from all of those sessions.